**Seeing a tool-usage webhook arrive from the Claude Agent SDK**

An incoming POST that carries a tool name and a timestamp is the evidence that a tool-usage webhook hook works in a Claude Agent SDK application, whether it's written in Python or TypeScript. To produce one, swap the placeholder address (`https://api.example.com/webhook`) for an endpoint whose traffic you can observe, then give the agent a prompt that makes it use a tool. The callback also has to be registered for the event that follows a successful tool call, which is `PostToolUse`.